**My manager wants a promise that every chart arrives once we ship `mcp-client-2026-11-21`. Can I give it?**

No. That beta header is required for the Claude MCP connector to deliver tool images, but it guarantees nothing. Omissions come in two groups. The first is absolute, with four cases: the header is missing, the tool reports an error, the model is Claude Mythos Preview or a Claude 4.7 or earlier model, or the deployment is Microsoft Foundry hosted on Azure. The second group holds cases where images *can* be left out, such as animated files, too many images, or tool result clearing. That list gives examples and isn't exhaustive.

What you can promise is graceful handling. Check each block's `type` before reading it as an image, since an omitted picture becomes a `text` block.